**Q: So, my Python Agent SDK tool returns really long text, and Claude Code keeps saving the output to a file. I'd like it to stay in the conversation. Is there a setting per tool?**

There is: `maxResultSizeChars` on `ToolAnnotations`, the hints passed as the `annotations` argument of `tool()` in the Claude Agent SDK for Python. It is an `int` (default `None`) giving the number of characters up to which Claude Code keeps that tool's text result inline in the conversation instead of saving it to a file. The ceiling is 500,000.

```python
from claude_agent_sdk import ToolAnnotations

hints = ToolAnnotations(maxResultSizeChars=200000)
```

Results that contain images aren't affected by it. The typed field needs SDK 0.2.140 or later, and versions 0.1.55 through 0.2.139 accept it as a keyword argument.